# Design note: where state lives in a Claude Code mod test

Tests for a Claude Code mod's interface involve state in three places, and each behaves differently under `claude plugin test`.

**Saved values are whatever the test stubs.** A stub is a function registered with `on` that answers in Claude Code's place. When the test has to read what the mod wrote to `$.store`, a `Map` serves as the backing:

```typescript
const saved = new Map<string, unknown>()
on('store.get', ($, e) => ({ value: saved.get(e.key) }))
on('store.set', ($, e) => {
  saved.set(e.key, e.value)
  return { value: undefined }
})
```

An assertion such as `expect(saved.get('count')).toBe(2)` then inspects the write directly.

**Within one test, mounts share the module.** `$.ui.mount` draws the mod's interface, and repeated calls use the module already loaded. A counter pressed once in a `terminal` mount and once in a `desktop` mount ends with `2` saved, because the second mount picks up where the first stopped.

**At the start of a test, `$.state` holds its defaults.** That matches the condition after a user runs `/clear`, so a test needs no extra step to reach it. To exercise recovery, omit `session.start` and fire the event that follows `/clear`:

```typescript
on('store.get', () => ({ value: 7 }))
on('classic.SessionStart', () => ({}))
await $.classic.SessionStart({ source: 'clear' })
```

Here a fixed answer replaces the `Map`, since the test only needs the store to hold `7` already. For a pane that shows the count on its second tab, the test then mounts the pane, calls `ui.press({ key: 'tab-two' })` on the returned handle, and uses `find` to look for `Count: 7`.

Passing depends on the mod's `classic.SessionStart` hook copying the stored number into `$.state` ahead of the draw. If that hook is absent, the pane reads `Count: 0`, `find` yields `undefined`, and `toBeDefined` fails.